External sites can be opened in the Claude Code desktop app's Browser pane by default. An organization that wants neither its users nor Claude browsing outside sites there, yet still needs localhost dev server previews to run in the Code tab, gets that result from one organization-deployed key: `disableBrowserExternalNavigation`. Its scope is managed settings only, so a user, project or local settings file is not the place for it. Because only the desktop app reads the key, it changes nothing in the terminal CLI.